# Three parties and one organization ID in customer-held EFS setups

When a company builds on Claude Platform and lets a customer hold storage under Enterprise Frontier Safeguards (EFS, in beta), three parties are involved: the customer, the company (called the platform here), and Anthropic. For an encryption key, the work passes along that chain. The customer generates a new key inside its own AWS KMS, Google Cloud KMS or Azure Key Vault account. The platform receives the key's details and registers them. Anthropic then encrypts certain data at rest with the key.

The platform stands between the customer and Anthropic throughout. Anthropic publishes a customer-managed encryption key (CMEK) guide for each cloud, and the customer works from it selectively, passing over the "In Claude" parts and all Claude Console material, which are the platform's job. Any instruction to contact Anthropic is redirected to the platform.

Several organization IDs may be within reach, and only one is right. The customer's own Anthropic organization, if it has one, is not used. Neither is the platform's internal organization. The correct value is the UUID of the platform organization that carries customers' traffic, taken from the organization settings page in the Claude Console with the `org_` prefix removed.

The attachments that follow are durable. A customer's Amazon S3 or Google Cloud Storage bucket is tied to the platform's Anthropic organization starting with its first successful attach. A key attachment is permanent as well: archiving the workspace and deleting the customer's user profile still do not allow Anthropic's record of the key to be deleted.